Investigators drafting a protocol for an NIH-funded Phase 2 or Phase 3 trial under an FDA Investigational New Drug (IND) or Investigational Device Exemption (IDE) application have a suggested format to follow. Near its end come a conflict of interest policy (10.1.12), additional considerations (10.2), abbreviations (10.3), a protocol amendment history (10.4) and references (11). The format is stored as FDA-Clinical-Protocol-Template.md among the assets of the clinical-trial-protocol skill, which Anthropic publishes in the anthropics/healthcare repository on GitHub.